To record a month of a client's Square sales, an accounting firm can ask Claude for a summary journal for each location. Card and cash takings are included, along with gift cards, tips, sales tax, refunds and discounts, and the firm's own choice of income account decides where each category goes. The plugin behind this is Numbers Game – Square, whose marketplace listing states that the user sees the journal before posting and that Claude posts only that displayed journal.